**What does database-backed user state look like in a Zoom Team Chat bot, and how do I save state when the user may already have a row?**

The production example in the Team Chat samples reference of the partner-built Zoom plugin for Claude wraps a `user_state` table in two async methods, `get(userId)` and `set(userId, state)`:

```javascript
const userState = {
  async get(userId) {
    return await db.query('SELECT * FROM user_state WHERE user_id = $1', [userId]);
  },
  async set(userId, state) {
    return await db.query('INSERT INTO user_state (user_id, state) VALUES ($1, $2) ON CONFLICT (user_id) DO UPDATE SET state = $2', [userId, state]);
  }
};
```

The `set` method is an upsert, meaning one statement that either inserts or updates. It inserts a row for the user, and on a `user_id` conflict it updates the existing row's `state` instead.